Every morning, a genealogy-research service asks the Claude API which subscribers Anthropic has limited or stopped serving. The hand-written HTTP call comes back with a `400`, and single-subscriber lookups say nothing about limits at all.

The service is listing user profiles, the per-customer records on Claude Platform, with `enforcement_status[]=restricted` and `enforcement_status[]=banned`. The first thing to inspect is the request's `anthropic-beta` header. If it includes `user-profiles-2026-09-04`, or any earlier user profiles beta, two things happen. Responses omit both `enforcement_status` and `enforcement_actions`, and the `enforcement_status[]` list filter returns a `400`.

To fix it, the developer removes the user profiles beta from the header. Any other betas listed in `anthropic-beta` should stay where they are, so the edit takes out one value and doesn't delete a header that other betas still use.